The Bronto connector, which links Claude to the Bronto observability data platform, exposes 16 tools. Its Claude marketplace listing names them as follows:

```
create_monitor
create_saved_search
get_all_datasets_keys
get_coverage
get_datasets
get_datasets_by_name
get_error_summary
get_key_values
get_keys
get_saved_searches
get_usage
run_saved_search
search_logs
search_monitors
timeseries
validate_monitors
```

Together the tools support what the listing describes: querying telemetry in plain language and turning findings into monitors, saved searches and Investigation Reports.